**Shaping the tool set of a merged agent**

A merged agent inherits two tool lists, and they need tidying. Tools should be organised around what the user wants and not around the API they call. Two wrappers for one API become one, and a pair of tools where the first always feeds the second is replaced by one tool that performs both lookups and hands back both results. Anthropic's single-agent-loop-kit gives this guidance in step 2, "Merge two subagents", under the heading "Combine the tools".